Which version of a repository skill does a Claude Managed Agents agent get? It gets the version in the checked-out state of the mounted GitHub repository, and without further configuration that is the default branch. To load skills from another branch or from a specific commit in the Managed Agents beta, set it in the `github_repository` resource's `checkout` field, which the C# and Go SDKs call `Checkout`.